**`bash_20250124` in the Claude Messages API**

`bash_20250124` is the `type` value that declares the bash tool in the `tools` array of a Claude Messages API request (`POST /v1/messages`). The entry's `name` is fixed as `"bash"`, which is how the model calls the tool and how it appears in `tool_use` content blocks.

```json
{
  "type": "bash_20250124",
  "name": "bash"
}
```